**We really have no choice but to change a published plugin's slug in the `claude-plugins-official` marketplace. How do we keep existing users from breaking?**

Add an entry to the top-level `renames` map in `.claude-plugin/marketplace.json`, mapping the old slug (the entry's `name` value) to the new one:

```json
"renames": {
  "old-name": "new-name"
}
```

The Claude Code plugin loader reads this map and transparently rewrites the old slug to the new one on the user's next sync, so existing installs auto-migrate. The anthropics/claude-plugins-official README reserves this for renames that are genuinely unavoidable, since `name` is meant to be immutable after publication. If only the label in the UI needs to change, use `displayName`.